Hana is studying for an accounting qualification in the evenings. Whenever she types a practice question into her AI assistant, a finished solution comes back, and she has taken to covering the screen with a notebook so she can try it herself first.

She can drop the notebook and change what she asks for. In the AI Fluency for Students course on Claude Academy, this skill is Description, one of the 4Ds (Delegation, Description, Discernment, Diligence). Applied to learning, Description means steering the AI to act as a tutor or coach rather than an answer-giver. Hana can tell Claude, or another assistant, that she wants help learning, not completing assignments, and ask it to pose questions instead of giving direct answers. One instruction the course suggests for problem-solving is: "Guide me with hints and questions, don't solve it for me".